**Does the whole question have to match?**

Kwame is a student building his first document assistant. He worries that a keyword lookup will treat the user's whole question as one long string and find nothing unless a document repeats it word for word.

BM25 (Best Match 25), a popular lexical search algorithm for RAG (retrieval-augmented generation) systems, doesn't work that way. Its first step tokenizes the query, which means breaking the user's question into individual terms. The Claude Academy course "Building with the Claude API" gives this example:

```
"a INC-2023-Q4-011"  becomes  ["a", "INC-2023-Q4-011"]
```

The query yields two terms, and the hyphenated incident ID stays whole as one of them. The later steps operate on those separate terms: BM25 counts how often each appears across all documents, gives rarer terms more weight, and returns documents with more instances of the higher-weighted terms.